An executive assistant has been handed the company's board dinner on top of his usual duties. He needs a page for the event, a way for people to sign up, a seating plan, some emails and a summary afterward, and he would rather not jump between screens for each one.

The RSVPify connector for Claude covers that list. RSVPify is an event operations platform, and its connector, listed in the Claude marketplace, lets a user do six kinds of work from a chat: build event websites, create registration forms, manage guests, seat guests, send campaigns and generate reports. The listing says all of this happens "without leaving the conversation."

In practice he writes each request to Claude in plain language, asking first for the website and form, later for the seating and emails, and finally for the report.